While adding a Claude-powered recipe helper to a meal-planning app, a developer works with Claude Code as a coding assistant. Before each task he pastes in long stretches of API reference text, worried that the generated calls will otherwise be out of date.

The Claude API skill supplies that material. Released on April 29, 2026, it is an open-source Agent Skill that gives Claude up-to-date reference material for building on two surfaces: the Messages API and Claude Managed Agents. It spans eight languages.

Since the skill comes bundled with Claude Code, this developer has nothing separate to fetch. Anyone who wants to read it or obtain it directly can find it in the Anthropic skills repository, under `skills/claude-api`:

```
https://github.com/anthropics/skills/tree/main/skills/claude-api
```